Building a spreadsheet from nothing in Python takes a workbook object, a sheet, some cell assignments and a save call. A formula goes in the same way as a value, by assigning a string that begins with an equals sign:

```python
wb = Workbook()
sheet = wb.active
sheet['B2'] = '=SUM(A1:A10)'
sheet.append(['Row', 'of', 'data'])
wb.save('output.xlsx')
```

Here `append` adds a whole row, and `Workbook` comes from `from openpyxl import Workbook`. This is the openpyxl pattern for creating new Excel files that the xlsx skill shows in the excel-demo of anthropics/claude-agent-sdk-demos.